Helen's property-management agent has grown to forty functions that Claude can call, and she worries that all those argument definitions crowd out room for the conversation. She is sketching code to hand Claude only a few of them per request.

The Claude Agent SDK already addresses this with tool search, which is on by default. Tool search defers SDK MCP tools, meaning the custom tools served from an in-process MCP server built with `createSdkMcpServer` in TypeScript or `create_sdk_mcp_server` in Python. Claude sees each tool's name in a compact list and loads a tool's full schema, the declaration of its arguments, on demand.

With tool search disabled, every tool in the server's `tools` array consumes context window space on every turn. Helen can list all forty and leave the default in place. In TypeScript, `alwaysLoad: true` keeps a chosen tool's full schema in the initial prompt.